The Claude Fable 5 promotion allowed subscribers to spend up to 50% of their weekly subscription limit on Fable 5 at no extra cost. It ended on July 19, 2026 at 11:59:59 PM PT. Fable 5 was the only model it covered; Fable 5.2 and Fable 5.1 were never part of it. Users on the Pro plan or on standard Team seats can still use Fable 5, either with usage credits (which pay for usage beyond the plan) or by upgrading to the Max or Ultra plan.